A Java tool used with Claude should check its own input, because it can be executed even when the call's JSON was invalid. Truncation is handled another way: if `max_tokens` ended the output in the middle of a tool call, that call is not run. These two behaviors describe the Claude Java SDK tool runner when it streams through `toolRunner.streaming()`.

```java
var turns = toolRunner.streaming(); // validate input inside each tool
```